**How big are charts, tables and images supposed to be on a Pitch Agent slide?**

The pitch-deck skill in Anthropic's Pitch Agent plugin, found in the anthropics/financial-services repository, sets minimum sizing principles in its formatting standards, and they differ by type of visual. A chart should take up a substantial portion of the area designated for it. A table has a stricter rule: it should fill the width of its designated section completely. An image should be sized appropriately for its context and should never be thumbnail-sized. These minimums are stated as principles, with no fixed measurements attached.